**`PermissionUpdate` variants (TypeScript Agent SDK)**

`PermissionUpdate` is a union type in the TypeScript Agent SDK that describes operations for updating permissions. Its `type` field selects one of six variants: `addRules`, `replaceRules`, `removeRules`, `setMode`, `addDirectories` or `removeDirectories`. The remaining fields depend on the variant, with one exception: all six include `destination`, typed as `PermissionUpdateDestination`.

```typescript
const update: PermissionUpdate = {
  type: "removeDirectories",
  directories: ["/tmp/scratch"],
  destination: "session",
};
```